Through `AskUserQuestion`, a tool that shows the user questions with selectable options, `/claude-api build-eval` collects the decisions that shape an eval of a Claude app. This `claude-api` skill workflow uses the tool instead of free-text prose for choices such as the type of grader (the method that scores outputs), where the inputs come from, what "good" means and which guardrails matter.